Mid-conversation system messages take a different form in each Claude product that offers them. The feature adds a system instruction after a conversation has started, on select models. With the Messages API, the developer appends a message whose `role` is `"system"` to `messages`, at the point where the instruction should start applying:

```json
{"role": "system", "content": "Use metric units from now on."}
```

With Managed Agents, the developer sends a `system.message` event, which covers that turn and all later turns.